A typo has lived in the deploy account's name since the first week of a chess-coaching app, and a developer finally wants it corrected. GitHub Actions still deploys as that account through a trust rule.

In the Anthropic Terraform provider for the Claude API, changing the `name` of an `anthropic_service_account` replaces the account. The API also won't archive the old account while a federation rule still targets it, so removing the old one first runs into that refusal. A `lifecycle` block handles the case by having Terraform create the replacement before it destroys the original:

```hcl
resource "anthropic_service_account" "ci" {
  name = "chess-coach-ci"

  lifecycle {
    create_before_destroy = true
  }
}
```

The developer includes this block on a service account that an `anthropic_federation_rule` targets, then applies the corrected name.